**Q: How much effort should I put into describing a custom tool for the Claude API? The field is optional, and I've already written a schema for the inputs.**

The `description` field on a custom `Tool` is optional, but Anthropic's Messages API reference says tool descriptions "should be as detailed as possible." Its reasoning is that the more information the model has about what the tool is and how to use it, the better it will perform. Having an `input_schema` does not make the prose redundant: Anthropic notes that natural language descriptions can reinforce important aspects of the tool's input JSON schema. For a weather tool whose schema requires a `city` property, for instance, the description could explain what the tool returns and restate that a city must be supplied.